**Q: I heard Code w/ Claude 2026 had something on AI and patents. Was that just a blog post, or an actual talk I can watch?**

It was an actual session, and it was recorded. The title was "Where code meets court: AI at the legal-technical frontier," and it was part of Code w/ Claude 2026. Its subject was applying AI to patent law, a field that its description presents as needing large-scale legal research and technical understanding of new inventions at the same time. The session's page on claude.com carries that short description along with a "Watch recording" link, so anyone who missed it can view the recording there.